Fearing that yesterday's conversations would vanish, the developer of a podcast-research assistant wrote a nightly job that copies every agent run into a spreadsheet, just so that producers can reread them later.

The records were never about to disappear. In Claude Managed Agents (beta, header `managed-agents-2026-04-01`), a session is a stateful resource, and its transcript persists until you delete it. A finished run stays stored, and removing it takes a deliberate deletion by the developer.

The feature's data retention status is consistent with this. Claude Managed Agents is not eligible for zero data retention (ZDR). There is one exception: self-hosted Managed Agents under Legacy ZDR. Running self-hosted workers doesn't qualify on its own, because the exception applies only under Legacy ZDR.